**Q: My hand-written Ruby loop around the tool runner needs exit conditions and some type checks. What does a solid version test for?**

In the Claude Ruby SDK's tool runner (beta), an error-checking loop has two exits and three checks. It stops when `next_message` yields nothing, and after any turn whose `stop_reason` is not `:tool_use`. In between, it confirms the last message has the `:user` role and Array content, then looks for `:tool_result` blocks with `is_error` set:

```ruby
loop do
  message = runner.next_message
  break unless message

  tool_results = runner.params[:messages].last
  if tool_results && tool_results[:role] == :user && tool_results[:content].is_a?(Array)
    tool_results[:content].each do |block|
      if block[:type] == :tool_result && block[:is_error]
        raise "Tool failed: #{block[:content]}"
      end
    end
  end

  break if message.stop_reason != :tool_use
end
```

Roles, block types and stop reasons are compared as symbols.